An overnight job summarizes thousands of hotel reviews. Its throttle watches how much capacity is left, when capacity resets and how long to wait before retrying. Assuming that none of this would carry over to Claude, the developer replaced the throttle with a fixed sleep between OpenAI Python SDK calls.

The original throttle can return. The Claude API's OpenAI SDK compatibility layer, through which an official OpenAI SDK can test Claude models, fully supports these five response headers:

- `x-ratelimit-remaining-requests`
- `x-ratelimit-remaining-tokens`
- `x-ratelimit-reset-requests`
- `x-ratelimit-reset-tokens`
- `retry-after`

Code that reads them directly keeps the same names. Only the two headers for the total limits differ: the request limit is in `x-ratelimit-requests` and the token limit is in `x-ratelimit-tokens`. Rate limits for this layer follow Anthropic's standard limits for the `/v1/messages` endpoint.